**Q: My team keeps forgetting the Friday update, and last month I sat on an urgent email for two days. Is that the sort of problem Anthropic's "Scheduled tasks" webinar with Andela is aimed at?**

Yes, those are the two problems that Anthropic's page for the webinar names. In its words, "Weekly updates get skipped and urgent emails get missed when they depend on someone remembering." A scheduled task is recurring work that Claude runs on a schedule, and the page says that such tasks handle this work while the user is away. The session, titled "Scheduled tasks: hand Claude the work you repeat every week," was scheduled for Dec 22, 2026, and promised to show attendees how that works.